**Q: How do I create and pass the fallback state for Claude's refusal middleware in Python, TypeScript, C#, and Go?**

The beta refusal fallback middleware in the Claude SDKs retries refused requests from a fallback list, and it has a companion state object called `BetaFallbackState`. Each of these four languages builds and supplies it in its own way:

- **Python:** construct `BetaFallbackState()` and pass it by entering `with state:`.
- **TypeScript:** construct `new BetaFallbackState()` and give it as the `fallbackState` request option.
- **C#:** call `BetaFallbackState.Create()` and pass it with `using (state.Use())`.
- **Go:** build `&betafallback.BetaFallbackState{}` and supply `betafallback.WithBetaFallbackState(state)`.

The Python form looks like this:

```python
state = BetaFallbackState()
with state:
    ...  # your beta Create a Message call
```

Python and C# use a scoped block, so neither takes the `fallbackState` option that TypeScript uses.